A junior chemist has a project full of rough, half-wrong first attempts, and before bringing it over from her old desktop research app she wonders whether her labmates will see it straight away.

Projects from the standalone Claude Science app that she adds to Claude at claude.ai/move-claude-science are private to her until she shares them. Adding a project doesn't show it to labmates; sharing is a separate action that she takes.

Her lab is on a Team plan, which adds one condition. On Team and Enterprise, added projects are stored in the organization's account, and the organization may be able to access them, for example through data exports. Her drafts therefore stay out of her colleagues' view until she shares them, but she shouldn't assume that the organization itself has no way to reach them.